**System security: remote access, passwords and mobile devices**

Anthropic's system security measures include several that govern logins and devices. Secure remote access requires multi-factor authentication, meaning more than one form of verification. Strict password policies apply, along with unique login credentials. Mobile device management policies are also in place. Anthropic names these among the industry-standard measures, not an exhaustive list, that protect the data of consumer users on Claude Free, Pro and Max, including Claude Code used from those accounts.